**What does each row in Claude Code's agent view show?**

Three things. A row in agent view shows the session itself, that session's last response, and when you last touched it. Agent view is the screen in the Claude Code CLI that gathers all of your sessions into one list, whether they are running, waiting on you, or done. With several sessions going in parallel, the rows let you read the most recent response from each and see how long you have left it alone. Anthropic released agent view as a research preview, announced on May 11, 2026.